**I'm starting a fresh integration that manages MCP tunnels. A teammate's old notes say to call `/v1/organizations/tunnels/{tunnel_id}/reveal_token` on the Admin API. Is that still the right starting point?**

Those notes are out of date for new work. That Admin API endpoint, a `POST` that reveals a tunnel's connection token, is deprecated, has been superseded by `/v1/tunnels` on the Claude API, and will be removed after a migration window.

A new integration should target `/v1/tunnels` with two things in place. First, send the header `anthropic-beta: mcp-tunnels-2026-06-22`. Second, authenticate with a WIF token that carries the `workspace:manage_tunnels` scope. Both differ from the older setup, which pairs the `mcp-tunnels-2026-05-19` header with the `org:manage_tunnels` scope, so don't copy those values over from the notes.